Players of a text adventure type quickly. Claude, acting as game master, asks the game's dice-roll tool for a number, and before the roll is recorded the player sends "I duck behind the barrel!" The game appends messages in arrival order, so the player's line lands between the request and the roll.

That order breaks a Claude API rule. The `user` message with the `tool_result` blocks must come directly after the `assistant` message with the matching `tool_use` blocks, and no message may sit between them.

The game should hold the player's line until the roll is ready. If the turn called only client tools, the line can go in the same `user` message as a `text` block after all the results.

Async tool calls relax this only partly: a call's first `tool_result` must still follow immediately, while later blocks for that call go in later messages.